**Traces in Claude Desktop on 3P: destination and content**

Traces, a beta part of the OpenTelemetry export in Claude Desktop on third-party (3P), use the same `otlpEndpoint` (the collector address) and `otlpProtocol` (the transport) as the rest of the export. That includes the gRPC fallbacks, the cases in which Claude tab sessions switch from `grpc` to `http/protobuf`. The content of spans and span events follows the same `otlpContentCapture` categories that govern events. When no categories are enabled, traces carry metadata only: timing, tool names, durations, and token counts.